To be tidy, the author of a school's room-booking service replies to every request from its agent. When a request to cancel a booking comes through marked as refused, her Java handler skips the cancellation and sends back the text "not allowed".

Half of that is right. With Claude Managed Agents, a custom tool is one that the client runs itself, prompted by an `agent.custom_tool_use` event. When the event's `evaluated_permission` is `deny`, two rules hold: the tool must never be run, and the client must never send an answer for that call. The "not allowed" message is an answer, so it has to go. No `BetaManagedAgentsUserCustomToolResultEventParams` is built for a denied call.

The check belongs at the top of the handler. The `ask` value is treated differently: it is confirmed first, and only then is the tool run.